Halfway through a long code-migration run, the developer of a refactoring bot notices that the agent lacks the team's saved conventions. Those notes already sit in persistent storage from earlier runs, and the developer looks for a way to plug them into the session that is running now.

In Claude Managed Agents (beta), the notes live in a memory store, which is workspace-scoped persistent memory that survives across sessions. A store can be attached only at session-create time, so the running session cannot gain one. The fix is to create a new session and include the store in its `resources[]` array:

```json
{
  "resources": [
    {"type": "memory_store", "memory_store_id": "<store ID>"}
  ]
}
```

The entry's `type` is `memory_store`, and `memory_store_id` names the store. The bot's launch code should therefore decide which store a run needs before it creates the session.